**Cheapest way to load details for lots of Zoom users?**

Use the paginated list endpoint. According to the rate-limiting guide in the partner-built Zoom plugin (Anthropic's knowledge-work-plugins repository), looping over IDs and requesting each user separately costs N API calls for N users, whereas a bulk list request costs one call per page:

```javascript
// DON'T: Fetch users one by one (N API calls)
for (const id of userIds) {
  const user = await zoom.request('GET', `/users/${id}`);
}

// DO: Fetch in bulk (1 API call per page)
const allUsers = await zoom.request('GET', '/users?page_size=300');
```

The example sets `page_size=300`. With the list approach, your call count depends on how many pages you retrieve instead of on how many individual users you need.